Three content-farm sites keep turning up in the answers of a home-brewing supply store's recipe-troubleshooting agent. The developer is happy with the rest of the web and wants only those three gone from the store's self-hosted Claude Managed Agents server.

`web_tools.blocked_domains` does this. It is a server-wide setting that blocks the listed domains for every agent's `web_search` and `web_fetch` use once the operator adds it and applies the change. Adding it also turns on web tools.

The setting can't be used together with `web_tools.allowed_domains`, which limits agents to listed domains and their subdomains. The store picks one approach, and a short list of unwanted sites points to blocking.

Blocking affects which sites agents read. Like any domain list, it doesn't stop search queries from reaching the search service that the inference provider uses.